After a Claude Desktop update on a Claude for Government device, Chat conversations, Cowork tasks, or Code sessions may stop starting. Users see **Managed settings kept Claude Code from starting**, **Claude Code crashed**, or, in Chat and Cowork from version 5.1231.0, **Claude Code couldn't start**. If `main.log` reports that Claude Code "is newer than the maximum version allowed by your organization", the Claude Code inside the app's agent helper, which runs all three, exceeds the device's cap. That cap is `requiredMaximumVersion` in the Claude Code managed settings, and raising or removing it fixes the failure.